To reach an APPROVE, DENY or PEND recommendation on a prior authorization request, a payer's review first gathers the member, service, provider and clinical documents, then pulls structured clinical data from the paperwork, lines that evidence up against policy criteria, and assesses medical necessity. The result is a draft that professionals must review and confirm, and the README states that default mode never recommends DENY (decision logic is configurable in `rubric.md`). This work is done by Intake & Assessment, the first subskill of the Prior Authorization Review Skill in the anthropics/healthcare repository.